**Seeing spend with no cap assigned**

*No spend cap applies to me on our Claude apps gateway. Can Claude Code still show what I've spent?*

Yes, under certain conditions. When no cap applies to you, `/usage` in Claude Code lists your estimated spend under **Spend (UTC)**, for example:

```text
$13.06 today · $80.76 this week · $272.06 this month
```

The gateway must have an `admin:` block in `gateway.yaml`, which is the block that turns on the admin API and spend caps. Claude Code v2.1.319 or later is also required on both your machine and the gateway server. The amounts are the gateway's USD estimates; for billing, reconcile against the provider's usage reporting.